**Failed calls from an uncorrected MCP tunnel host**

A Docker Compose host with a wrong domain or ID doesn't drop out of a Claude Enterprise MCP tunnel: calls still reach it, and it fails them. Take an install with your own server certificate, a first host and two added hosts, one of which carries the wrong ID. That added host needs two changes. Store a connect token on it, because the ID is new, and correct the wrong value in its `.env`. Had only its domain been wrong, the `.env` edit would be the only one of the two it needs.